**Where to verify a domain, and why the Console page may be missing**

A Claude Console Admin who looks for the place to verify a domain for single sign-on (SSO) may not find it. Unless the organization has either worked with Sales to enable SSO or completed a merge proposal, Console does not show the page, which is called Identity and access (platform.claude.com/settings/identity). In Claude itself, the same job is done at claude.ai/admin-settings/organization, the page named Organization and access.